**Q: We run Claude Enterprise too. I assumed Jamf limited Claude Cowork to a pilot group of engineers. Did it?**

It did not. According to Anthropic's case study on Jamf, Claude Cowork has been enabled across all of Jamf's Claude Enterprise licenses since early 2026. The case study describes its role at Jamf as giving non-technical employees a way to build interactive, reusable tools without engineering involvement. Melissa Dunham, Jamf's Senior Director of Information Technology, pointed to dashboards as an example of the change, saying, "Bespoke dashboard building for a specific question was impossible before."